A spreadsheet, a PDF or a forwarded email is enough input for any workflow when a business hasn't connected its software yet, and Anthropic says results improve as tools are linked. For owners ready to link them, six named integrations are Intuit QuickBooks, HubSpot, Shopify, Stripe, Gusto and Canva, with 25 more available beyond those. Both routes, direct connections and file or email input, are part of Claude for small business.